The tool search cost test that Anthropic ran on Claude Sonnet 5 on August 19, 2026 carries a caveat about what the agent actually did. The triage agent's own two tools were always loaded, and every tool call went to one of them. Neither the tool search tool nor any tool in the added catalog was called in any run, whether the catalog was loaded or marked `defer_loading`. The reported saving of 45% at 502 tools is therefore the cost of carrying definitions that went unused.